**Limits on what Claude Code acts on and sees, as of version 2.1.323**

An agentic coding tool takes instructions from several channels and acts on a computer through several others. Claude Code 2.1.323 narrowed four of these channels.

The first concerns workflows, which run agents. An app can mark a prompt as not typed. Since 2.1.323, a prompt with that mark no longer reaches a workflow's agents as the user's request. The same release made a second, unrelated change to workflows: in the desktop app's Code tab, they pause at a usage limit and continue after the limit resets.

Hooks in cloud scheduled tasks are the second channel. Before the release, a `PostToolUse` hook from the user's own settings could replace the plan in the result of `ExitPlanMode`. In cloud scheduled tasks, such a hook can no longer do so.

The remaining two changes apply to macOS. Computer use now refuses key chords that hold Space with Control or Option. It also refuses more of the system shortcuts that need the user's grant. The Bash sandbox on macOS changed as well, so that `lsof` and similar tools may show less about processes that a command did not start.

Each change has its own boundary. The hook rule is stated for cloud scheduled tasks, the usage-limit pause for the desktop app's Code tab, and the key chord and `lsof` changes for macOS.